During code review, a platform engineer named Fatima notices that a teammate's script for pulling the text of a Claude artifact version has no `x-api-key` header. She is about to comment that the script forgot to send its key.

The script is following the documented pattern. It calls Download artifact content, an endpoint of the Claude API's Compliance API, and the documented example for that endpoint authenticates with a bearer token in the `Authorization` header and sends no `x-api-key` at all. For this endpoint, `x-api-key` is listed as an optional string.

```bash
curl https://api.anthropic.com/v1/compliance/apps/artifacts/$ARTIFACT_VERSION_ID/content \
    -H 'anthropic-version: 2026-10-21' \
    -H "Authorization: Bearer $ANTHROPIC_COMPLIANCE_API_KEY"
```

Fatima checks instead that `ANTHROPIC_COMPLIANCE_API_KEY` holds the team's Compliance API key and that `anthropic-version`, which is not marked optional, is present. The call returns the version's full text content, for compliance purposes.